Forward proxies handle only part of the traffic from a Claude Enterprise MCP tunnel stack: the connections to Anthropic. Two requests to the network team apply to every forward proxy, with or without TLS interception. The first is to allow those connections. The second is to place no time limit and no size limit on the tunnel client's long-lived connections, because the calls on a connection end when it is closed.